**Q: My Managed Agents session went idle and I suspect the model declined the task. Can PHP code see that in the events?**

It can from version 0.53.0 of the Anthropic PHP SDK. That release (2026-09-30) added a refusal stop reason to Managed Agents session idle events, along with `stop_details` on those same events. When you handle an idle event, check its stop reason for a refusal and read `stop_details`.

Version 0.53.0 made a second Managed Agents change that affects session handling: it added repository error types to session errors. Code that branches on the kind of session error needs 0.53.0 or later to have those types from the SDK.